**Quieting PR Steward on a single pull request**

When only one GitHub pull request needs fewer progress comments from Claude Code's PR Steward agent, you have two routes. You can put the `claude-pr-steward-muted` label on it yourself, or you can post a command and PR Steward applies the label. Removing the label or commenting `@claude steward unmute` reverses the mute. The command requires write access to the repository and must be a top-level comment containing nothing else:

```text
@claude steward mute
```